Checking a mobile app on forty physical phones takes fifteen minutes, and a QA agent's `run_device_suite` tool has just been called by a script that Claude wrote. Waiting for the suite won't work.

With programmatic tool calling on the Claude Messages API, Claude's code waits about 4 minutes for a tool result, and its calls can't be async, so `status: "running"` is not an option. The application sends a final result within that time that says the work continues. Claude gets the output from a later tool call. The same `user` message can also carry a late result, meaning the outcome of another call that was answered earlier as running:

```json
{
  "role": "user",
  "content": [
    { "type": "tool_result", "tool_use_id": "toolu_08", "content": "Suite 31 continues. Call get_suite_report with 31 for the output." },
    { "type": "tool_result", "tool_use_id": "toolu_02", "content": "Build 77 signed and uploaded." }
  ]
}
```

Setting the tool's `allowed_callers` to `["direct"]` avoids such calls from code.